**Claude's part in simplifying Anthropic's terms**

To make its Terms of Service easier to understand, Anthropic gave the document a new organization and simplified it, and Claude provided some help with the rewrite. The reworked text was part of the Consumer Terms of Service that took effect on April 15, 2024. In Anthropic's summary of key changes, this reorganization and simplification appeared under the name "Enhanced clarity."